An Interest Group (IG) in the Model Context Protocol (MCP) project facilitates discussion and knowledge-sharing around a topic area. Its purpose is to identify problems and gather requirements, and its outputs are problem statements, use cases and recommendations. Active contribution is expected in an Interest Group, just as it is in MCP's other group type, the Working Group. The role is defined in SEP-2149, a Specification Enhancement Proposal created on 2025-01-15. That proposal has Final status and does not reflect changes made after it was finalized.